A Model Context Protocol (MCP) contributor who has put in the minimum time for a role is not owed that role. Take a Member with six months of standing: the 6+ month requirement on the Maintainer nomination checklist is satisfied, and that opens the door to consideration without guaranteeing the promotion. The principle that time minimums work as floors rather than targets is laid down in SEP-2148, the MCP Contributor Ladder, created on 2026-01-15.